**The Darwinbox Plugin for Claude: Scope and Safeguards**

Darwinbox is an HR platform, and its plugin is listed in the Claude marketplace. The listing describes a tool for applying for leave, tracking attendance, managing hiring and onboarding, filing expenses and more from Claude, with the permissions a person already holds in Darwinbox.

The connection runs through Darwinbox's MCP server, the component that gives Claude a set of named tools for working in the platform. According to the marketplace listing, this server provides Claude with secure, permission-aware access across nine areas: Leave, Attendance, Recruitment, Onboarding, Expenses, Helpdesk, Performance, Talent and Payroll self-service.

Two rules described in the listing govern how that access behaves.

The first concerns identity. Each action is carried out as the signed-in user, under that user's existing Darwinbox role permissions. A person working through Claude can therefore see and change only what they could already see and change in Darwinbox itself. This is the sense in which the access is permission-aware.

The second concerns write actions, meaning the actions that file something in Darwinbox. These follow a review-then-submit flow. Claude first displays the details and asks for confirmation, and nothing is filed before that step. Someone applying for leave or filing an expense through Claude sees what is about to be submitted and is asked to confirm it.

The two rules cover different questions. Role permissions determine what a user is able to reach at all, while the review-then-submit flow determines what happens between a request to Claude and a filing in Darwinbox.